Searching a directory with `grep` and running `git push` are both shell commands, and a Claude API agent may need to issue either one. Claude produces the command, but Anthropic's infrastructure does not run it. The developer's harness (the code that receives Claude's tool calls) performs the execution, and a reference implementation from Anthropic is available for it. The client-side, Anthropic-provided tool that works this way is the bash tool.